Teaching Claude by demonstration is one way to convey how a tool's arguments should look: the format of a value, the layout of nested data, or the cases where an optional parameter should be sent. Each demonstration has a price in prompt tokens. A sample made of a few flat values adds about 100, while a sample with nested objects adds about 200, so three flat samples come to around 300. In the Claude API these samples go in the tool definition's `input_examples` array, which server tools and the computer use and browser use toolsets do not support.